**Pausing an MCP operation for a person's approval**

Some operations cannot continue until a human signs off: an approval gate, a review step, a confirmation prompt. A Model Context Protocol (MCP) server can model such a pause by running the operation as a task and switching its status to `input_required`. The polling client notices the status, finds the pending request in the `inputRequests` map and shows it to the user. These human-in-the-loop workflows are one of the recommended uses of the MCP Tasks extension.